**Q: I've shipped plenty of forks, and "must fix" labels usually turn out to be tidy-up advice. Can I skip those items in the riv2025-long-horizon-coding-agent-demo workflows for a first deployment?**

Not in this case. LEARNINGS.md in Anthropic's archived AWS re:Invent 2025 demo repository presents a full audit of all five GitHub Actions workflow files for hardcoded values, and it states that every item marked "[must fix]" breaks the workflow for any new deployment.

The five files are `agent-builder.yml`, `stop-agent-on-close.yml`, `deploy-preview.yml`, `deploy-infrastructure.yml` and `issue-poller.yml`. In both `agent-builder.yml` and `stop-agent-on-close.yml`, all four listed values carry the must-fix mark, among them the top-level `env.AWS_REGION` set to `us-east-1`.